An IT developer at a furniture manufacturer wants Claude Enterprise activity to flow into the company's internal operations portal. She looks through the Claude Console for a suitable credential and finds nothing.

What she needs is a Compliance Access Key, the credential for the Compliance API, and it is created in claude.ai. Once the Compliance API is enabled, either the organization's primary owner or an organization owner can make one:

1. Sign in to claude.ai.
2. Open the API settings page at `claude.ai/admin-settings/api-access`, listed as **API** under **Organization settings**.
3. Find the **Keys** section and click **Create key**.
4. Give the key a name.
5. Select one or more scopes, which are the permissions the key carries.
6. Click **Create**.

If the developer holds neither role, an owner has to go through these steps for her.